**Clicking in Claude Code's slash-command autocomplete menu**

The slash-command autocomplete menu in Claude Code responded differently to clicks starting with version 2.1.162, released on June 3, 2026. Clicking a command in the menu began filling it into the prompt instead of running it right away. To run the command after it has been filled in, the user presses Enter.